Keeping every test, including the slow ones, at its usual frequency while cutting wait time is possible when Claude Opus 5.6 runs independent pieces of a test suite simultaneously inside a single tool call. Scripts the model writes for checking or measuring get a soft time budget too:

```text
When you write a script to check or measure something, make it finish in about a minute, unless you need a longer run to get a reliable answer.
```

Both requests come from the slow-command reminder, which an application sends to the model as a system message.